To flag privilege escalation, a Claude Code hook script might test `[[ "$command" == *"sudo"* ]]` and then call `exit 2`. A prompt hook, in which an LLM reads an instruction, states the concern in words and names `su` alongside `sudo`:

```
"Check for privilege escalation (sudo, su, etc)"
```

The hook migration guide of the plugin-dev toolkit's hook-development skill, in anthropics/claude-plugins-official, calls this conversion "String Contains → Natural Language".